**Pairing a message with its ideal reply**

To show Claude what a good answer looks like, present the answer together with the message it responds to. A coffee company that has Claude draft replies to reviews would take a customer's review, such as one that says only "Meh.", and follow it with the reply that its roaster really posted. That pair, an incoming message of the kind Claude might face plus the reply you want in return, is what counts as one example in a prompt on Claude Platform.